**Q: What was wrong with existing app builders that Base44 wanted AI to fix?**

Anthropic's Base44 case study identifies two gaps. The first was intent: most app-building tools required users to think like developers, while non-technical people describe what they want to accomplish rather than how to architect it. Turning a sentence about a customer feedback dashboard into an app with data structures, authentication and real-time updates traditionally took development expertise.

The second gap was design. Backend functionality might work, but interfaces looked raw and unfinished, so teams still needed developers or designers to make prototypes production-ready. Base44 needed an AI that could bridge both, understanding natural language and producing apps that worked and looked professional from the start.